`/bg` and `claude --bg [task]` are two ways to background work in Claude Code's agent view, the session manager Anthropic introduced on May 11, 2026. The first takes any existing session and adds it to agent view:

```
/bg
```

The second launches a fresh session and skips the foreground entirely:

```
claude --bg [task]
```